**Decision Guide: Three Choices When a Claude API Agent Grows**

A travel-planning agent built on the Claude API gains features over time, and each feature raises a question about its tools, the functions that the application declares for Claude to call. This guide covers three of those questions.

**Should a new capability become another tool in the request?**
Add it when the agent's job needs it, and leave it out when it is only loosely related. A large number of tools can confuse the model, so the set offered to Claude should stay limited and focused. An agent that plans train trips needs timetable and fare lookups; a currency-history tool inherited from another project does not belong in its request.

**Is a one-line description enough, or should it be longer?**
Choose detail. The description is what Claude leans on most heavily to understand both the moment to use a tool and the way to use it. "Fares" gives it little to work with. "Look up the ticket price between two stations. Call this when the user asks what a journey costs" explains the purpose and the trigger.

**When a tool fails, should the application hide the failure or report it to Claude?**
Report it, gracefully and with substance. An informative error message lets Claude adapt its approach. Compare two replies for a failed fare lookup:

| Reply returned to Claude | What it offers |
|---|---|
| "Failed." | It gives no hint about what to change. |
| "No station named 'Central' was found. Include the city, as in 'Amsterdam Centraal'." | It names the cause and a way forward. |

The second reply gives Claude the information it needs to correct the call or to ask the traveller which station was meant.